**`anthropic-user-profile-id` on a Message Batches create call**

`anthropic-user-profile-id` on a Message Batches request applies one end customer's user profile to every request in the batch. At creation, the Claude API looks only at the ID's format, unless the workspace has a user profile attached. An ID that is well formed but would fail the remaining validation therefore still produces a batch. The failure shows up per request: each one ends with an `errored` result that contains an `invalid_request_error`.